For their daily work the engineers use Claude Code, while their colleagues in product and design spend most of their time in Claude Cowork and also use Claude Design. Anthropic's case study reports this split of Claude tools by role for the internal work of one team, the same one that built Claude-powered agents for small business customers: the AI Lab at the financial services company Qonto.